Onboarding end customers to Enterprise Frontier Safeguards (EFS, in beta) on Claude Models on Google Cloud (Google managed) starts with a change of credentials. A platform makes its onboarding calls either signed in to its default workspace through the `ant` CLI or with another credential for onboarding calls. The admin sign-in used during storage setup is cleared beforehand, ahead of the first end customer. Clearing it has two parts: leaving the CLI's admin profile and running `unset ANTHROPIC_AUTH_TOKEN`.